`npm run eval` is the grading command in Anthropic's Eval-Driven Agent Development workshop. It scores the slide decks that the workshop's Claude Managed Agent generates by combining programmatic checks with an LLM judge, which is a language model acting as a grader. It accepts a single task name or `--all`:

```bash
npm run eval -- technology
npm run eval -- --all
```